**Q: Why can't I upgrade my classic project?**

The user who created a classic Claude project can usually upgrade it to the new version (public beta on Team and Enterprise plans), but there are exceptions:

- Shared projects can't be upgraded.
- Some projects with scheduled tasks or local folders can't be upgraded either.
- Organizations with custom data retention can't upgrade at launch.
- An upgrade can't be started in Claude Mobile.

A project that can't be upgraded stays on the classic version, and Claude tells you the reason, so read that explanation first. If you tried from Claude Mobile or didn't create the project yourself, those are two quick things to check.